A junior associate at a brokerage is drafting her first report on a company the firm has never covered. Her charts are labelled however she happened to name them, and she wants a written standard to follow.

Anthropic's GitHub repository anthropics/financial-services has one. Its equity-research vertical plugin contains a skill called initiating-coverage, and that skill includes the Equity Research Initiation Report Template at `assets/report-template.md`. The template lays out the structure of a full initiation report. It marks one rule as critical: all charts, graphs and tables must follow the strict figure numbering conventions used in professional equity research. Tables count as figures just as charts do.

The full path is `plugins/vertical-plugins/equity-research/skills/initiating-coverage/assets/report-template.md`. The repository's README notes that research notes drafted with these tools are work product for review by a qualified professional.